`plugin_installation_preference_updated`, `role_assignment_granted` and `role_assignment_revoked` are Compliance API Activity Feed events that report changes to plugin access in Claude Enterprise. The first is emitted when an installation setting, which controls who can use an organization-owned plugin, is set or removed. It identifies the plugin by `name` and `marketplace_id`, not by `id`. The other two appear when a share is given or withdrawn in claude.ai.